A developer of an event-planning assistant wants to walk a designer through an agent run on her laptop. A browser page would be easier for them both to read than a terminal.

The `ant` CLI can show a Managed Agents session in the Console's session viewer, served locally:

```sh
ant beta:sessions connect sesn_011CZkZAtmR3yMPDzynEDxu7 --web
```

With `--web`, the command starts a server on `127.0.0.1`, prints the URL and opens the browser. Adding `--no-browser` skips the opening step, so she can take the printed URL to a browser of her choice. That URL works once, within two minutes.

The server runs until Ctrl+C. She leaves the `ant` process running throughout the walkthrough, because the page talks only to that process, which makes the API calls. Unlike the terminal view, `--web` does not need an interactive terminal.